Every Friday, Tomás asks Claude to draft the warehouse's weekly operations report, and every Friday he types the same fixes: put incidents first, use the team's headings, end with open actions. The draft comes out right only after the corrections.

That repetition is the sign that a custom skill would pay off. A custom skill is a folder with a `SKILL.md` file of instructions that Claude loads when a task matches the skill's description. It is worth writing when Claude does a task repeatedly and the result should be done the same way every time.

Good candidates are tasks where a person keeps correcting Claude with the same instructions: a team's report format, a review checklist, a multi-step procedure, or work that needs a reference file or a script to come out right. Tomás has the first kind, so his Friday fixes become the skill's instructions.